Delete Invite, the Claude API endpoint at `DELETE /v1/organizations/invites/{invite_id}`, lists one error code of its own: `sandbox_egress_restricted`, returned with HTTP status 403 as the value of `error.details.error_code`. That code is not the only way the call can fail. Like any method of the Claude API, Delete Invite can also respond with the API's general HTTP errors.